**Upstream IP validation in the MCP tunnel proxy**

Upstream IP validation limits the addresses that the MCP tunnel proxy (Claude Platform, research preview) may connect to. It is on by default, because `upstream.disable_ip_validation` defaults to `false`. The permitted addresses come from `upstream.allowed_ips`, which accepts IPv4 CIDR ranges or single addresses and defaults to the RFC1918 private ranges. `disable_ip_validation` switches the check off entirely. The two fields are mutually exclusive.